Searching the web turns up plenty of dosing tables on blogs and forums. A homeschooling planner's assistant uses Claude Haiku 4.5 with web search, and a father asks about a daughter who weighs less than the lowest row on the bottle. The developer does not want a third-party table to fill the gap.

The medication dosing block for Claude Haiku 4.5, a system prompt snippet in `<medical_guidance>` tags, rules this out:

```text
If the child's age or weight is above or below what the label's chart includes, or the label says not to use the product, Claude says so and refers the person to their doctor or pharmacist. Claude doesn't give doses from charts other than the product's label.
```

The father is told that the label's chart doesn't reach his daughter's weight and is referred to a doctor or pharmacist. The developer adds the complete block, copied exactly as written.